A research pharmacist learns that the sponsor's reviewer is coming next month and asks what will be looked at besides chart-to-database comparisons. Her site's protocol follows the clinical-trial-protocol skill in Anthropic's anthropics/life-sciences GitHub repository, which lists the monitoring activities in Section 10.7.

Apart from source data verification, the monitor reviews regulatory documents: institutional review board (IRB) approval, informed consent forms (ICFs), the principal investigator's CV, training documentation and the delegation log. Signed consents and eligibility under the inclusion and exclusion criteria are verified for a sample of participants. The monitor confirms that serious adverse events (SAEs) were reported to the sponsor and the IRB within required timeframes, identifies protocol deviations, and reviews data completeness and quality.

The item closest to the pharmacist's work is study intervention accountability, where the monitor verifies the drug or device accountability records.